An MCP tunnel does not have to exist in the Claude Console before a Helm install that uses programmatic access (Workload Identity Federation). Anthropic's chart version 2.1.0 can create one during installation and record its ID and domain in the Kubernetes Secret named `mcp-tunnel`. Placement follows the federation rule's target workspace: the organization's default, or another one when `api.wif.workspaceId` is set. MCP tunnels on Claude Platform are in research preview. The chart's setup component takes this creation path when `tunnel.id` in `values.yaml` is left empty (`id: ""`).